Lena, a data analyst, left a long Claude Code conversation about a reporting pipeline on Friday. On Monday she wanted to pick it up, but the remaining work was routine cleanup that she preferred to run on Sonnet. Her first idea was to start fresh and paste in her notes.

That isn't needed. A session reopened with `claude --resume` or `--continue` normally keeps the model it was saved on. There are exceptions, such as a saved model that has since been retired, where Claude Code follows its usual priority order for choosing a model instead.

To reopen the conversation on a model she picks, Lena passes `--model` at launch:

```bash
claude --continue --model sonnet
```

Setting the `ANTHROPIC_MODEL` environment variable is the other way to do it. Both the flag and the variable apply only to the session launched with them.